**Decision guide: did the Claude Code request reach your cloud provider?**

Credential errors in Claude Code fall into two groups. In one, the provider received the request and refused it. In the other, Claude Code never got credentials on its own machine and sent nothing. The opening words of the message tell you which group you are in.

**The provider refused the request**

- `Google Cloud authentication failed` follows a 403 from Google Cloud's Agent Platform. There a 403 signals an authorization denial rather than expired credentials, so suspect a missing IAM permission on your identity or a model that isn't enabled for the project.
- `Microsoft Foundry authentication failed` follows a 401 or a 403 from Microsoft Foundry. Either the Azure credential was rejected, or its identity lacks access to the Foundry resource.

**The request never left the machine**

- `API Error: Could not load AWS credentials` means the AWS credential provider chain gave Claude Code nothing usable.
- `API Error: Could not load Google Cloud credentials` means the same for your Google application default credentials.

With these two messages, read the detail that follows the `·`, because it names the cause:

| Detail | Cause |
| :- | :- |
| `Could not load the default credentials` | Application default credentials are missing |
| `invalid_grant` | The sign-in was revoked |
| `AWS default-chain credential resolve timed out` | The AWS default chain produced no credentials within 60 seconds |

An expired SSO session is another cause the detail can name. The timeout in the last row is also a local failure: Claude Code stopped resolving credentials and failed the request before it reached Amazon Bedrock, Claude Platform on AWS, or the Mantle endpoint.